When a form already exists as a PDF, a document or a block of text, it can be converted into an online Paperform form by uploading the file or pasting the text. Phrases like "make this paper form online" and "turn this PDF into a form" describe this task. In the Paperform plugin for Claude, the skill that performs the conversion is document-to-form.